**The `cursor` and expired pages in MCP caching**

A `cursor` is the request parameter that identifies a page in a paginated list request of the Model Context Protocol (MCP). It also serves to refresh cached data. According to the 2026-07-28 specification, once a cached page has expired, meaning its `ttlMs` freshness period has run out, the client SHOULD request that page again using its cursor. An exception applies when the cursor has become invalid: the client SHOULD then drop all cached pages and fetch the list from the beginning.